**Q: I only have about five documents to share. I take it the claude-for-legal law-student plugin won't work until I hit its minimum?**

It will still work, with thinner results. The `/law-student:cold-start-interview` skill targets 10-20 study materials across outlines, graded work, exam prep materials and class specifics. With fewer than 10, as in your case, your practice profile gets a LIMITED DATA flag: the skills operate, but their outputs are thinner until more is added. At 3 or fewer, the profile carries a strong LIMITED DATA caveat that the skills will be generic until you supply more. Once you've gathered more outlines, graded essays or old exams, you can sharpen the profile by re-running setup:

```
/law-student:cold-start-interview --redo
```